**`getHostContext()` and `hostcontextchanged` for layout**

`app.getHostContext()` in the MCP Apps SDK gives an MCP App view (the app's rendered UI in Claude) the `availableDisplayModes`, `displayMode` and `containerDimensions` values. The TypeScript below, where `app` is the `App` instance and `expandButton` is the view's button, hides the button when Claude doesn't offer `fullscreen` or the view is already in it, and applies a compact layout below 600 pixels. It runs after `connect()` and on each `hostcontextchanged` event. The `addEventListener` call requires `@modelcontextprotocol/ext-apps` 1.4.0 or later.

```ts
function layOut() {
  const context = app.getHostContext();
  const size = context?.containerDimensions;
  const canExpand = context?.availableDisplayModes?.includes("fullscreen") ?? false;
  expandButton.hidden = !canExpand || context?.displayMode === "fullscreen";
  document.body.classList.toggle("compact", !!size && "width" in size && size.width < 600);
}

app.addEventListener("hostcontextchanged", layOut);
await app.connect();
layOut();
```